Timestamps and actor IDs come in pairs on a Claude API federation rule: `created_at` with `created_by_actor_id`, `updated_at` with `updated_by_actor_id`, and `archived_at` with `archived_by_actor_id`. Workspace fields are `applies_to_all_workspaces`, `workspace_id` and `workspace_ids`. Alongside them sit `name`, `description`, `attributes`, `issuer_id`, `issuer_name`, `oauth_scope` and `token_lifetime_seconds`. All of these appear in the example response of the beta Archive Federation Rule endpoint, on an object whose `id` looks like `fdrl_01SDCCSbTxrXDpWc1phhtcfK` and whose `type` is `federation_rule`.